The **Jira & Confluence** entry in Claude Tag needs an Atlassian API token created without scopes. The entry sends its token to the site's own hostname, such as `your-domain.atlassian.net`, and Atlassian doesn't accept tokens with scopes there. Scoped tokens, service account tokens included, work only at Atlassian's `api.atlassian.com` gateway. An organization that requires them connects through that gateway with a custom connector.